**Q: I write long prompts for Claude Code in an external editor, but I keep forgetting what Claude just said. Can I see its last reply while I type?**

Yes. Pressing `Ctrl+G` in Claude Code opens the prompt you're typing in your external editor. Out of the box, that buffer holds only your prompt, because the Boolean global config key `externalEditorContext` defaults to `false`. Set it to `true` and the buffer begins with Claude's previous response, written as `#` comment lines that you can read while you compose your answer. Claude Code removes those lines when you save. Global config means the file `~/.claude.json`, so add the key there:

```json
{
  "externalEditorContext": true
}
```

Claude Code ignores this key in `settings.json`.